## Who checks the tool input when an application owns its loop?

The application does. A Python program that manages Claude API tool calls without the beta tool runner, and that needs output token by token, writes its own streaming loop. Those two conditions are the only reason to do so, since the runner streams too. In such a loop every user-defined tool should stream its input as it is generated, and the server then stops validating that input. A check against the expected fields must therefore run before each tool executes. The setting is `"eager_input_streaming": True` in the tool definition.

```python
with client.messages.stream(
    model="claude-opus-5-6", max_tokens=64000, tools=tools, messages=messages
) as stream:
    for event in stream:
        if event.type == "input_json":
            print(event.partial_json, end="", flush=True)
```